`claude-sonnet-5-5` requests have exactly one allowed entry in the array form of server-side refusal fallbacks, the form in which a request names the model that takes over after a decline. That entry is `claude-sonnet-5`. For `claude-sonnet-5-6` the allowed entries are `claude-sonnet-5-5` and `claude-sonnet-5`. On the Anthropic C# SDK's beta messages call:

```csharp
Model = "claude-sonnet-5-5",
Fallbacks = new([new("claude-sonnet-5")]),
Betas = ["server-side-fallback-2026-07-01"],
```

This beta is documented only for the Claude API and Claude Models on Google Cloud (Anthropic managed).